# Questions and answers: Claude plugins on Team and Enterprise plans

A plugin adds skills, MCP connectors, and commands and agents to Claude as one unit. On Team and Enterprise plans, the plugins page (claude.ai/customize/plugins) depends on choices made by an Owner of the organization.

**What does an Owner control?**
An Owner decides which plugin sources members see, including which Anthropic sources the organization includes. An Owner also decides whether members can add plugins of their own.

**Where do the listed plugins come from?**
They come from Anthropic's default marketplaces, from the directory, and from any that the organization provides.

**A friend on a Pro plan sees directory plugins that I don't. Why?**
The directory's plugins appear on Free, Pro, Max, Ultra, Team, and Enterprise plans. On Team and Enterprise, however, a member sees the directory only if the organization keeps it among its sources.

**My Add menu has no Upload plugin option. What should I do?**
Ask an Owner whether members are allowed to add their own plugins.

**How do plugins from my organization's own repositories reach me?**
Plugins that an organization distributes from its own repositories come through organization settings. **Add > Add marketplace** is the separate route for a marketplace, meaning a Git repository of plugins, that you add yourself.

**If members can add their own, which repositories work as a marketplace?**
GitHub and GitHub Enterprise repositories work, and so do public repositories on GitLab and Bitbucket. Anthropic's directory checks don't cover plugins added from a marketplace URL, so add only marketplaces you trust.